**Listing vaults in the Claude API**

The Claude API has a beta endpoint, List Vaults, that returns vaults as `BetaManagedAgentsVault` objects. It is called with `GET /v1/vaults`, and its results are paginated, meaning that one response carries one page of vaults together with a token for reaching the page after it.

Three query parameters shape the request, and all of them are optional: `include_archived`, `limit` and `page`. A call with none of them is valid.

The response body has two fields. The first, `data`, is the array of vaults on the current page, sorted so that the newest vault comes first. The second, `next_page`, is a string token for the following page, or null once no results remain. An example response with status 200 looks like this:

```json
{
  "data": [
    {
      "id": "vlt_011CZkZDLs7fYzm1hXNPeRjv",
      "archived_at": null,
      "created_at": "2026-03-15T10:00:00Z",
      "display_name": "Example vault",
      "metadata": {
        "environment": "production"
      },
      "type": "vault",
      "updated_at": "2026-03-15T10:00:00Z"
    }
  ],
  "next_page": "page_MjAyNS0wNS0xNFQwMDowMDowMFo="
}
```

The single vault in this response shows seven fields. Its `id` starts with `vlt_`, and its `type` is `"vault"`. The `display_name` is "Example vault", and `metadata` holds one entry, `environment`, with the value `production`. Two timestamps, `created_at` and `updated_at`, are set, while `archived_at` is null. Because `next_page` here is a string rather than null, a client reading this response has another page to request.